Claude Platform on AWS, Claude Models on Google Cloud (Anthropic managed) and Microsoft Foundry (hosted on Anthropic) offer Agent Skills, and the Claude API's Skills details carry over to them. That includes listing Skills in `container.skills` and needing the code execution tool. Exceptions fall in two areas: sharing scope, meaning how custom Skills are shared, and each platform's availability. On Foundry, for instance, only deployments hosted on Anthropic qualify, and `GET /v1/skills/{skill_id}/versions/{version}/content` is not supported.